Amazon Bedrock and Google Cloud Vertex AI each run their own retirement schedule for Claude models. The older models that either platform still serves accept `temperature`, `top_p` and `top_k`, except under API version `2026-10-21`, which rejects those sampling parameters on every model. During an upgrade to the `anthropic` Python SDK 1.x, a call whose pinned model has been retired by its platform first needs a replacement model. That replacement's rules then determine whether the sampling setting is kept or dropped.